**Serving a generated plugin that is too big to copy**

A rendered SDK export can be larger than Claude Code will copy, since copying fails above 256 MiB or 20,000 entries. Claude Code can skip the copy: it puts links to the directory's top-level entries in the plugin's cache entry and reads the files where they are, with no content hashing and no size limit. A marketplace entry asks for this by setting `"mode": "link"` on its `command` plugin source, the type whose shell command prints the plugin's path. Windows is the exception, because the install is refused there and `"mode": "copy"` has to be declared.

```json
{
  "name": "formatter",
  "source": {
    "source": "command",
    "command": "my-tool claude-plugin-path",
    "mode": "link"
  }
}
```